A software tester named Owen has an agent clicking through his company's booking screens. He assumes that giving the model as much reasoning as possible will always improve the results, as he would expect with a hard programming puzzle.

Anthropic's May 2026 article "Best practices for computer and browser use with Claude" explains why that assumption doesn't always hold. UI automation, meaning tasks done by operating an application's interface, is fundamentally different from coding or math problems. Most computer use actions are perceptual and mechanical: the model identifies the right element and clicks in the right place. Such actions are not deeply logical.

For the Claude 4.6 models, Anthropic's testing found that `max` effort gave no accuracy benefit over `high` while increasing output token cost, and Anthropic notes this advice will change as models evolve. For Claude Opus 4.7, `max` used more tokens and gave the best score.